**Leftover API credentials stop Claude Code from starting under a gateway policy**

A saved Claude Console API key, a configured `apiKeyHelper`, or an `ANTHROPIC_API_KEY` or `ANTHROPIC_AUTH_TOKEN` environment variable makes Claude Code quit on launch where administrators require a Claude apps gateway sign-in. The developer deletes the helper entry, unsets the variable, and removes any stored key with:

```bash
claude auth logout
```

Next they launch `claude` and use `/login`, unless the session picks a cloud provider through `CLAUDE_CODE_USE_*`, which then needs no sign-in. The exit message for this case reads `Administrator policy requires a Cloud gateway sign-in on this machine`.